**List Federation Rules with curl**

List Federation Rules, a beta organization endpoint of the Claude API, is called from curl as follows:

```bash
curl https://api.anthropic.com/v1/organizations/federation_rules \
    -H 'anthropic-version: 2026-10-21' \
    -H "Authorization: Bearer $ANTHROPIC_API_KEY"
```

The command lists the federation rules in your organization. Despite the variable's name, the bearer value must be an OAuth access token with the `org:admin` scope, because this endpoint does not accept Admin API keys.